**Q: I'm new to this. Claude's response came back with a whole bunch of tool calls at once. Do I send a message for each result, or what?**

Follow the agent loop in the Claude Cookbook's programmatic tool calling (PTC) tutorial of November 24, 2025: one user message carries all the results. PTC lets Claude's code call your tools from the code execution environment, so a response can hold several calls. Using the Anthropic Python SDK's beta Messages API (`advanced-tool-use-2025-11-20`), the loop appends the assistant's content first, gathers every `tool_result` block into a list, then appends that list once:

```python
messages.append({"role": "assistant", "content": response.content})
tool_results = []
for block in response.content:
    if isinstance(block, BetaToolUseBlock):
        ...  # run the tool and build the string `content`
        tool_results.append({
            "type": "tool_result",
            "tool_use_id": block.id,
            "content": content,
        })
messages.append({"role": "user", "content": tool_results})
```